An online shop uses Claude to draft product descriptions. Its developer adds a second tested version in a `v1/` directory containing only scores and transcripts. The report builds without complaint, yet the panel that should explain the edit is blank.

In evals built with `/claude-api build-eval`, `results.jsonl` and `traces/` suffice while only `baseline` exists. The non-baseline files matter as soon as `v1/` is added, whether by hand or by `/claude-api hillclimb`. Omitting them raises no error, and the report's Harness Changes panel is quietly empty.

The developer adds these to `v1/`:

- `change.md`: what changed and why.
- `change.patch`: a unified diff of the edited files, cut against real source paths.
- `<name>.before.<ext>` and `<name>.<ext>`: a snapshot pair per edited file.

Respectively, they supply the panel's rationale, its diff view and the cumulative diff versus baseline.